**Q: We set up Anthropic's oncall-kit repo and passed the replay test. Is that score the main thing we should be watching from now on?**

No. The kit's `eval/replay.md` says three operational metrics outrank the replay score. Replay evaluation grades Claude's diagnoses of past, resolved incidents one at a time, while these three standing measures judge the on-call system as a whole rather than any single diagnosis. They are tracked weekly:

1. On-call health, which covers incidents, pages and false pages.
2. A rubber-stamp fraction, which captures how often a human acted on a diagnosis with no recorded verification step.
3. A "bad change escaped" counter, the team's equivalent of PRs reverted because a bad merge got through.